A museum is captioning its photo archive by submitting large groups of scans to Claude together, with the house cataloging style stored as a skill. After the museum adopts its own encryption key, the archive's developer opens a ticket to work out how bulk jobs, skills, and backup copies can be brought under it.

The ticket can be closed with a short answer. With customer-managed encryption keys (CMEK) on Claude Platform, data that the Batch API and the Skills API store at rest is encrypted with the museum's key. Backups and snapshots inherit that key as well.

The wording "at rest" sets the boundary. Data that isn't at rest, data with a TTL (time to live) shorter than 24 hours, and data written before the key took effect remain under Anthropic's key.